In the partner-built Zoom plugin for Claude, setup-zoom-mcp is a planning skill. It plans a Zoom MCP workflow and decides when MCP should be used alone and when a hybrid REST API + MCP architecture is called for. Its description lists three occasions for using it: "planning AI workflows over Zoom data, deciding between MCP and REST, or defining a hybrid MCP architecture."